# Briefing: `url_sources` on the `web_fetch` tool in Anthropic's Terraform provider

**Subject.** `anthropic_beta_agent` is a data source in the public beta Anthropic Terraform provider. It reads a Claude Managed Agents agent, including the settings of the agent's `web_fetch` tool. This briefing covers one read-only attribute of that tool, found at `tools.agent_toolset_20260401.configs.web_fetch.url_sources`.

**Purpose.** The attribute reports which sources contribute URLs that `web_fetch` may fetch. It always takes the object form. An unset `url_sources` is null, which means that every source is allowed.

**Contents.** Three read-only attributes sit inside it, one for each kind of source:

- `client_tool_results` covers custom tools. It says which custom tools' results contribute URLs that may be fetched. Left unset, it is null, and the results of every custom tool are allowed.
- `server_tool_results` covers two tools, web_search and web_fetch. It says which of the two have results that contribute fetchable URLs. Left unset, it is null, and both are allowed.
- `user_input` covers the text of user messages. It says whether URLs that appear in that text may be fetched. Left unset, it is null, and those URLs are allowed.

**How to read a null.** The rule is the same at both levels. A null `url_sources` allows all sources, and a null in any of the three nested attributes allows everything in that attribute's category. Someone inspecting an agent through this data source should therefore read null as permissive.